**Q: Developer menu vanished in Claude Desktop after applying a 3P config. How do I get back to the inference settings?**

Choose **Help → Troubleshooting → Enable Developer Mode** again. The **Developer** menu returns, and Developer Mode then stays on. From there, **Developer → Configure Third-Party Inference…** reopens the in-app configuration window, where Claude Desktop's third-party (3P) inference settings are edited.

If **Enable Developer Mode** is missing as well, check the configuration's `developerModeEnabled` key. When it is set to `false`, Claude Desktop shows neither the **Enable Developer Mode** item nor the **Developer** menu. You can also open the window by clicking **Setup** in the account menu at the bottom of the sidebar, unless a managed profile or a bootstrap server supplies the configuration.